A caseworker takes over a file that runs to hundreds of pages and needs one detail before a phone call in ten minutes. In Binti, the platform for child welfare agencies, the feature built for this is Chat with Binti AI, which is powered by Claude.

Instead of searching through the documents, he types his question in natural language, meaning ordinary words, and queries the case information instantly. According to Anthropic's case study on Binti, the AI in this feature cites its sources for every answer, so he can see where the response came from. The feature also includes feedback mechanisms for continuous improvement. Chat with Binti AI is one of three core features that Binti runs on Claude, alongside Binti Form and Case Note Completion and Binti Translate.